At a biotech company, help desk lead Omar is getting tickets about connecting outside tools to Claude, and he wonders whether an administrator recently changed the rule that limits those connections to the company's confirmed domains. Asking each admin in turn has gone nowhere.

The Claude API's compliance activities feed answers the question directly. The activity type `org_connector_domain_guard_updated` (object `OrgConnectorDomainGuardUpdated`) records that an Enterprise admin changed whether connectors are restricted to verified domains. It carries a boolean field named `enforced`, along with an `actor` and an optional `created_at`.

```
GET /v1/compliance/activities?activity_types[]=org_connector_domain_guard_updated
```

With the results, Omar can compare the time of the change against his ticket dates and see which actor to contact. The `activity_types[]` filter cannot be combined with `exclude_activity_types[]` in the same request.